**Did the user press Stop, or did the turn finish?**

Lena's desktop coding assistant has a Stop button, and she keeps her own flag to remember whether a reply was cut short.

The Python Agent SDK reports this in `ResultMessage.terminal_reason`, which says why the query loop ended. Values include `"completed"`, `"max_turns"`, `"api_error"`, `"aborted_streaming"` and `"aborted_tools"`. The last two mean the turn was aborted before completing, commonly by `interrupt()` or by a permission callback returning `PermissionResultDeny` with `interrupt=True`.

Her code must handle `None`, which appears on CLI versions that predate the field, on results from local commands such as `/voice` or `/usage` (they bypass the query loop), and on synthesized error results emitted when the session fails fatally.

```python
def was_aborted(msg):  # msg is a ResultMessage
    return msg.terminal_reason in ("aborted_streaming", "aborted_tools")
```